Five tasks can run in parallel when a person hands four of them to Claude Code and concentrates on the one that remains. That picture of multiplied engineering capacity appears in Anthropic's customer case study on Rakuten, the Japanese technology company. It comes from Yusuke Kaji, who is Rakuten's General Manager of AI for Business.